**Our traffic to Claude goes out through a shared proxy. Any catch to allowlisting that proxy's IP?**

Yes, it weakens the protection. IP allowlisting, available in beta, makes a leaked API key or stolen sign-in much harder to use, because covered requests must come from a listed public address. Once a shared proxy's address is on the list, an attacker holding a leaked key or a stolen sign-in could potentially send requests through that proxy and pass the check.

You can still add the address, but weigh that exposure when deciding whether to list it.